**"App not appearing in Team Chat"**

"App not appearing in Team Chat" is caused by the Team Chat surface not being enabled, according to the Team Chat troubleshooting guide in the partner-built Zoom plugin (anthropics/knowledge-work-plugins). The fix has four steps: open Zoom Marketplace → Your App → Features → Surface, check **Team Chat**, configure the Home URL and Domain Allow List, and save the changes.